Lena's nightly job at a logistics firm suddenly gets 404 on every call for Claude spending caps. She expected a bad key to give 401, so she hunts for a typo in the URL.

In the Claude Enterprise Admin API (public beta, Enterprise plans with usage credits enabled), 404 `not_found_error` covers a missing resource and also an API key that is unknown, expired or revoked. Her key is worth checking. The other statuses are these:

- 400 `invalid_request_error` means invalid input, an unsupported parameter value, a mismatched page cursor or an unmet precondition.
- 401 `authentication_error` means the `x-api-key` header is missing.
- 403 `permission_error` means the key lacks the required scope, `read:spend_limits` or `write:spend_limits`.
- 429 `rate_limit_error` means the rate limit was exceeded.
- 500 `api_error` means an internal error.